Gaspard's agency is handing a finished project to the client, who wants Claude's pull request reviews on that repository under their own Claude organization. In Code Review, removing the repository lets another Claude organization set it up. Gaspard, a Claude Ship admin, opens **Organization settings > Claude Ship** on claude.ai, clicks **Edit** on the repository's row, and then clicks **Remove repository** at the bottom of the dialog. Removal isn't possible while the repository's GitHub organization is covered as a whole, which happens when **Review runs** is set on the organization's row. In that case he turns off the repository's **Code review** switch instead, keeping in mind that a Claude Approvals policy can still start billed reviews with that switch off.